A key for Claude's Compliance API turns out to hold `delete:compliance_user_data`, though the tool using it only reads. Can that one permission be dropped? It cannot be removed from the existing key. An owner in the Claude Enterprise organization creates a replacement with just the read scopes that the tool needs, and afterward deletes the original. The reason is that a Compliance Access Key's scopes are immutable after creation.